**`response.context_management.applied_edits`**

`response.context_management.applied_edits` is where a Claude API response reports that tool-result clearing fired, meaning old tool outputs were dropped from context. Each edit can carry `cleared_tool_uses`, the number of tool results cleared, and `cleared_input_tokens`, the number of tokens freed. The Claude Cookbook's context engineering agent loop (Python) reads these with `getattr(..., None)` and logs a clearing event for each edit.

```python
cm = getattr(response, "context_management", None)
if cm is not None and getattr(cm, "applied_edits", None):
    for edit in cm.applied_edits:
        cleared_uses = getattr(edit, "cleared_tool_uses", None)
        cleared_toks = getattr(edit, "cleared_input_tokens", None)
```